The YUV420 conversion sample in the Zoom plugin's UI Integration Guide for Zoom Video SDK Windows reads three planes from one buffer, `yuvData`. Y is found at `y * width + x`. U and V share a chroma index of `(y / 2) * (width / 2) + (x / 2)`. The U plane begins at offset `width * height`, and the V plane follows at `width * height + (width/2)*(height/2)`.

```cpp
int yIndex = y * width + x;
int uvIndex = (y / 2) * (width / 2) + (x / 2);

int Y = yuvData[yIndex];
int U = yuvData[width * height + uvIndex];
int V = yuvData[width * height + (width/2)*(height/2) + uvIndex];
```